**`DescribeBucketKey` and four other unused grants**

`DescribeBucketKey` allows `kms:DescribeKey` on the bucket's key, with no `kms:ViaService` condition, in the verify role's policy from the Amazon S3 Terraform setup file for Enterprise Frontier Safeguards (EFS). When the file was written, Anthropic did not make this call; the grant exists so a later use needs no update. `ReadInventoryManifests`, `ListInventoryReports`, `ReadBucketTags` and `ReadIntelligentTieringConfiguration` carry the same note. `ReadInventoryManifests` reaches only `manifest.json` and `manifest.checksum` files under `inventory/` and `safeguards-data/inventory/`.